**Why warnings and bans never appear in one review case field**

Code that reads compliance review cases from the Claude API's beta `GET /v1/compliance/review/cases` endpoint will miss warning letters and organization bans if it looks at the older singular field. That field can only be a `refusal` object or null. Read the plural array `enforcement_actions` to see refusals, warnings and bans together, and stop relying on `enforcement_action`, which is deprecated. A case with a warning and no refusal looks like this:

```json
{
  "enforcement_action": null,
  "enforcement_actions": [{ "type": "warning_letter" }]
}
```